`--header` and `--card-var` supply the inputs a Server Card (the JSON description of a remote MCP server) declares when the MCP Inspector CLI connects with `--server-card`. `--header "<name>: <value>"` fills a header the card leaves open, and names match case-insensitively. `--card-var <key>=<value>` is repeatable and fills everything else: URL `{var}` templates and the variables inside a header the card fixes.

```bash
mcp-inspector --cli --server-card https://example.com/mcp/server-card \
  --header "X-Api-Key: $API_KEY" --card-var region=eu --method tools/list
```